One supported API, beta status, every model: that is the extent of SDK tool runner support on five of the seven platforms that offer it. The tool runner executes a developer's tools when Claude calls them, and on these five it is listed for the Messages API with nothing listed for Managed Agents. They are Microsoft Foundry, Amazon Bedrock, Amazon Bedrock (bedrock-runtime), Claude Models on Google Cloud (Google managed) and Claude Models on Google Cloud (Anthropic managed).